**A fix for one case type can break another**

An edit aimed at one group of eval cases may damage a group that was already passing, and watching only the targeted number hides that. Two counts expose it: how many unsupported answers remain, and how many previously correct answers became wrong. The first should fall and the second should be zero. In the August 2026 Meridian demo, no correct answers were lost. Claude Academy's Introduction to Evals course asks for this review of all result columns, before and after, following every prompt change.